Priya runs IT for an engineering firm whose developers already use the Claude Code command-line tool. Several of them want to juggle multiple coding sessions in a window instead of terminal tabs, and she dreads building a second configuration for a new tool.

Code in Claude Desktop on third-party (3P) covers both concerns. It is the Claude Code interface embedded in the desktop app. Underneath, it runs the same Claude Code engine as the standalone CLI, so developers keep the engine they already work with. On top of that engine it adds a graphical session manager. It also inherits the Claude Desktop on 3P configuration automatically, so the profile Priya already deploys to those devices carries over to Code. One caveat applies: if a session has Claude Code's own managed settings, Claude Code by default ignores Claude Desktop's managed policy values, such as the sandbox limits.